**Q: Two of our scripts edit the same Claude Tag Bundle. What happens if both change it around the same time?**

The later of the two updates wins. That rule applies to Update Bundle, the Claude API's beta endpoint `POST /v1/organizations/claude_tag/bundles/{bundle_id}`, which edits a Bundle, the named set of access that Claude can use in a Slack channel or workspace.

Suppose one script sets `display_name` to "Support tools" and the other then sets it to "Helpdesk tools". The Bundle ends up named "Helpdesk tools". Since the update is partial, a field that the later request leaves out is unchanged by that request. Having each script send only the fields it intends to change keeps it from overwriting the other script's values in the remaining fields.